# Office hours: maintaining a long-running Claude API agent after its first compaction

*Notes from a session with a developer whose catalog-cleanup agent uses compaction on demand, the beta Claude API feature in which the application requests a summary that replaces older turns.*

**"The agent compacted once, and now the history is large again. Am I stuck?"** No. A conversation whose first element is already a compaction block, the summary returned by the earlier round, can go through compaction again once it has grown long.

**"It still fits in the context window. Why bother?"** Fitting is one of two goals. Compaction keeps a long task from exceeding the window, and it also holds the active context down, which matters because response quality declines as a conversation gets longer.

**"After the first round, the agent needed the list of skipped product codes, and the summary didn't have it."** That is the situation a custom summarization prompt is meant for: the default summary left out something that a later turn required. Keep in mind that your prompt is used instead of the default prompt, so write it as a complete instruction that covers everything the summary should hold, including the skipped codes.

**"Much of the history is old lookup output that nobody needs. Must Claude summarize that too?"** Look at context editing for that material. It takes a different approach from compaction: old tool results or old thinking blocks are cleared according to a rule, and nothing is summarized. Compaction is the tool for older turns whose content should survive in condensed form, while context editing suits tool results or thinking that can simply go.